**Sample notice to send to people who attest on the Security posture page**

Attester details available through the Compliance API are personal data, so the people who attest should be told before an integration collects them. The notice below suits a Claude Enterprise organization that is about to ingest Security posture activities.

> **Subject: What is recorded when you attest in Security Center**
>
> When you mark a control on the Security posture page in claude.ai as Completed, Accepted risk or Failed, you create an attestation, a recorded statement of how we stand on that recommended setting or practice.
>
> *What the Activity Feed records.* The Compliance API Activity Feed shows what changed, when, and who made the change. It gains an activity, also called an event, each time you attest, change an attestation or clear one. Attestations that end automatically appear there only some of the time.
>
> *What we will copy.* Activities that you cause include your user ID, the email address you had at that moment, and the IP address and user agent of your request. Our copies will continue to exist after you stop being a member of the organization.
>
> *What Anthropic stores.* For each control, Anthropic holds the latest attestation together with any comment saved alongside it. A comment can run to 2,000 characters. Our tools cannot read comments, because neither the feed nor the results endpoint returns them.

One line is worth adding if the organization uses customer-managed encryption keys, zero data retention for Claude Code, or a HIPAA-ready Enterprise plan: Anthropic stores attestations under each of these as well.